# From deeper agent runs to a lower bill: the sequence at Dust

Dust builds a platform on which company teams deploy AI agents. Anthropic's case study of Dust links a change in Claude's tool use to a saving of roughly $10K per day through the following stages. It does not name the Claude versions involved.

1. **Agents went deeper.** Autonomous tool-calling depth grew from 4–5 steps to 8+ steps per agent run. Dust made no engineering changes to get this.

2. **Old limits got in the way.** Earlier models had produced truncated or unreliable results past a handful of tool calls. When Claude could chain many steps accurately, co-founder and CTO Stanislas Polu found that "Our existing defaults, three tools per run with a maximum of eight, were too restrictive," since the model would hit the limit and truncate its results.

3. **Dust rebuilt the loop.** The redesigned execution loop supports up to 24 tool calls per run.

4. **Longer workflows became practical.** Dust's Deep Research agents, orchestrated by Claude, coordinate sub-agents across data warehouses, the web and internal sources. They run for ten minutes or more to produce one synthesized report, and the longer runtime raised token consumption.

5. **Caching offset the cost.** With Anthropic's Applied AI team, Dust optimized prompt caching, which lets repeated context be read from a cache. The result had three tiers: globally shared instructions cached for an hour, and workspace context and per-user context on shorter windows.

6. **Spend fell.** Cache reads went from about 30% to 65% of input tokens, input spend dropped 22%, and overall model spend dropped 18–19%. The case study says this gives Dust more capacity to run agents deeper and longer.